Which Terraform type matches which organization-level task on Claude Platform? In the Anthropic provider (beta):

- Create a workspace or manage its members: `anthropic_workspace`, `anthropic_workspace_member`
- Define a service account or add it to a workspace: `anthropic_service_account`, `anthropic_workspace_service_account`
- Configure federation: `anthropic_federation_issuer`, `anthropic_federation_rule`, `anthropic_federation_rule_workspace`
- Manage an external key: `anthropic_external_key`

This list is partial, so check the Terraform Registry for the remaining types and for data sources. Among the types above, an Admin API key reaches only workspaces, workspace members and external keys.